How a customer names its own IAM roles can lock them out of an Enterprise Frontier Safeguards (EFS) S3 bucket. A role called `anthropic-efs-reader` is denied all S3 actions, because it matches `role/anthropic-efs-*` without matching `anthropic-efs-${RoleDigest}-*` (RoleDigest is the stack's 20-character value) in the bucket's account. Moving it under a path, as in `role/team/anthropic-efs-reader`, fails too, since that fits `role/*/anthropic-efs-*`. Keeping `anthropic-efs-` out of both name and path avoids the problem. In Anthropic's CloudFormation template, the first denial is `OnlyThisStacksAnthropicRoles` and the second is `NoAnthropicRoleUnderAPath`.